A single email address receives Anthropic Support's reply when an organization on Claude Models on Google Cloud (Anthropic managed) asks for more capacity in the Claude Console, and only one such request is allowed every 24 hours. Organizations that have customer-managed encryption keys (CMEK) turned on, HIPAA readiness, or a zero data retention (ZDR) arrangement are excluded, and they meet either **Contact sales** or an error at submission. Everyone else reaches the form through the **Request higher limits** button, top right on the Rate limits page.